**Q: Some rows in my registrant list only have a person's name or a company name. I assume Claude will work out the likely email address or domain for those when I use the Common Room prospect skill?**

No, the skill forbids that. In List Mode, which qualifies a list the seller pastes or attaches, the Common Room prospect skill tells Claude to find one identifier for each row: an email, a LinkedIn URL or a domain. When a row has none of the three, Claude is to report it to you. The instruction reads "never guess an email or domain from a name," so a name-only row gets flagged instead of receiving a made-up address.